**Expressing who pays for a request**

Billing for a request appears in two types of the Claude platform's beta Messages API. Declaring which organization is billed for the request is the role of an object called `BetaBillingPolicy`. Stating who is billed is done with a string that is either `"self"` or `"user_profile"`, and those two values make up the type named `BetaBillTo`.

```
"self"
"user_profile"
```